DocuSeal, a document signing plugin in the Claude marketplace, provides five tools. Its listing names them in this order:

- `search_templates`
- `create_template`
- `send_documents`
- `search_documents`
- `load_template`

Three of the five names refer to templates and two refer to documents. The plugin as a whole lets users create document templates, send them for signing and track submission status through Claude.